**Am I correct that in the Zoom Windows Meeting SDK I shouldn't keep using a controller pointer from an earlier meeting after the user leaves and joins another?**

Yes. Controllers, the per-feature objects such as `IMeetingAudioController` that you obtain from `IMeetingService`, should be fetched again after a meeting is joined or left, because pointers obtained before the change may be invalid. The Zoom plugin's guide in Anthropic's knowledge-work-plugins repository lists this among its practical rules as "Re-get After State Changes". Once the client is in the new meeting, call the getter again, for example `meetingService->GetMeetingAudioController()`, and use the pointer that it returns in place of the old one.